Pinning a version in a Claude Managed Agents (beta) cloud environment looks different for each language. Python uses a double equals sign, as in `"sqlalchemy==2.0.30"` under `pip`. Ruby uses a colon, as in `"rails:7.1.0"` under `gem`. An `@` appears for Node.js (`"express@4.18.0"` under `npm`), Rust (`"hyperfine@1.18.0"` under `cargo`) and Go modules (`"golang.org/x/tools/cmd/goimports@latest"` under `go`). System packages installed through apt-get, such as `"graphviz"`, go under `apt`. These six keys belong to the environment's `packages` field.